Support for Claude Fable 5 and support for Claude Sonnet 5 came to the same Claude Platform feature in a single update on July 10, 2026. The feature carried research preview status when those two models were added to its supported list. A developer tracing when either model became usable with it should look for that date under the feature's name, Dreams.